Lena automates a design studio's desktop software, where one shortcut requires keeping two modifier keys pressed while clicking twice on a shape. She wants to know whether a single action can express that.

It can. In the Claude Messages API, `ComputerDoubleClickInput` is the input of the computer toolset's `double_click` action, which double-clicks the left mouse button. It accepts an optional `text` field, a string or null, that names a key combination to hold down during the action. Example values are `"ctrl"`, `"shift"` and `"ctrl+shift"`. Despite the field's name, it specifies keys to hold.

For Lena's shortcut, the input pairs the combination with a pixel coordinate:

```json
{ "coordinate": [300, 450], "text": "ctrl+shift" }
```

An ordinary double-click leaves `text` out, since the field is optional.